**How long should we hang on to prompt logs for Claude on Google's managed service, and what's the point of keeping them?**

Anthropic recommends keeping at least the last 30 days. The logs help you understand your activity and investigate possible misuse.

For Claude Models on Google Cloud (Google managed), prompts and completions are logged through Agent Platform's request-response logging service. Turning that service on doesn't give Google or Anthropic any access to your content. Data sharing, the separate setting used for Claude Opus 5.6, works differently: it gives Anthropic access to your prompts to that model and its responses. If you change logging while data sharing is on, set `updateMask` to `loggingConfig` in the `setPublisherModelConfig` request to keep data sharing on.